Naming owners and running an intake are two steps that come before any of the five Claude Enterprise rollout decisions (Structure & Identity, Access, Governance, Spend and Visibility). The administrator first names who owns each decision. An intake follows, and it flags which decisions need extra attention at that particular company. The reason for starting with ownership is that a decision nobody owns is one of the quickest ways for a rollout to stall.